**Q: We pass thinking blocks back on each turn. On Claude Sonnet 5.6, can I still rewrite old messages, or swap the system prompt partway through a chat?**

Leave them as they are. When you send thinking blocks back to Claude Sonnet 5.6 through the Messages API, keep three things unchanged: the earlier turns, the system prompt, and the tools. This rule holds for every starting model. For code coming from Claude Sonnet 5.5, edits to earlier turns returning errors by default is one of the biggest changes in Claude Sonnet 5.6.

Your rollout plan is affected as well. If you are migrating from Claude Sonnet 5.5 or Claude Haiku 5.5 and a migration step changes your system prompt or tools, apply that step in new conversations.